**Fragment syntax for git-based plugins and marketplaces in Claude Code**

Fragment syntax is the form `owner/repo#branch`, in which a name follows the `#` character after the repository. Claude Code 2.0.28, released on October 27, 2025, added it to give git-based plugins and marketplaces support for branches and tags. The pattern looks like this:

```
owner/repo#branch
```